Reading a complete list of Managed Agents (beta) deployments from the Claude API means following a cursor. Each response from `GET /v1/deployments` places its `BetaManagedAgentsDeployment` objects in the `data` array and supplies an opaque value that points to the next batch. Pass that value in the `page` query parameter of the next request, and stop once it comes back null. The response field holding the cursor is `next_page`.

```json
"next_page": "page_MjAyNS0wNS0xNFQwMDowMDowMFo="
```